**Turning an invoice PDF into a spreadsheet**

Extracting a table from a PDF invoice and saving it as a spreadsheet requires no setup in Claude's sandbox. On the PDF side there are pypdf, pdfplumber, pypdfium2, pdf2image, pdfkit, tabula-py, reportlab[pycairo] and Img2pdf. For the spreadsheet side, openpyxl, xlsxwriter and xlrd are present. The same environment also carries python-docx, python-pptx, pillow and pyarrow. Together they form the pre-installed file processing libraries of the code execution tool on the Claude API, whose container cannot install extra packages at runtime.